`BetaManagedAgentsAgentReference` is the resolved form of a multiagent roster entry in the beta Claude Managed Agents API for Amazon Bedrock. It refers to an agent at a concrete version through three fields: `type: "agent"`, a string `id` and an int32 `version`. In a request, the entry may be written as an agent ID string, a versioned agent reference, or `self`.

```
BetaManagedAgentsAgentReference object
  type: "agent"
  id: string
  version: number (format: int32)
```